**Q: I've already built an agent on Claude Managed Agents. If I bring it into monday.com, only I can give it work, correct?**

No. monday.com's Bring Your Own Agent capability, abbreviated BYOA, makes it possible for Claude Managed Agents to join the monday platform. An August 2026 claude.com article explains that once it is on the platform, an agent one person has built can become a teammate that the whole team can mention and assign work to. BYOA is one of four capabilities through which customers use Claude inside monday.